A bicycle parts seller named Tomasz has just finished approving rewritten descriptions for his catalog. He asks whether the machine-readable product information that search engines use can now be pasted onto every page.

Before adding anything, Claude is supposed to look at what the pages already carry. That instruction comes from the catalog refresh guidance in the seo-ai-visibility skill of Anthropic's small-business plugin. The reason it gives is that most store platforms generate `Product` structured data (also called schema) themselves. Adding another block without looking can leave a page with two blocks that conflict.

The wording is direct: "Most store platforms generate it — check what is already there before adding a second, conflicting block." So the first move on Tomasz's store is an inspection of the existing schema, and the addition of `Product` schema with `Offer` depends on what that inspection finds.